While drawing the integration diagram for a drone-survey flight planner, a developer leaves one box blank. Pilots refine a mission across many messages, and some interface has to summarize the early ones without invalidating Claude's recent reasoning. Which API goes in the box, and does it change per cloud?

It is the Messages API everywhere. Compaction and preserved thinking, where the API writes a summary and thinking blocks in kept turns can stay valid, is listed under the Messages API with Beta status on the Claude API, Claude Models on Google Cloud (Google managed), both Microsoft Foundry hosting options, Amazon Bedrock and Claude Platform on AWS. No other API is listed for it.

In the Python SDK on the Claude API, the call is `client.beta.messages.create` with `betas=["compact-2026-09-04"]` and `compaction={"type": "summarize"}`. The supported models are what vary by platform.